# Trace: the `messages` list of one Claude subagent, request by request

This hypothetical trace follows a subagent in Anthropic's Python SDK orchestration mode example for the Claude API, running on `claude-opus-5-6`. A subagent is a small agent loop assigned one subtask of a parallel fan-out.

**Start.** `messages` holds one user message, the subtask prompt. The system prompt is passed separately. It tells the subagent that it is one of many parallel agents with a single subtask, that it should investigate directly and verify facts with bash instead of guessing, that it finishes with exactly one `report_findings` call, and that findings are wanted rather than narration.

**Every request** opens `client.messages.stream(...)` as a context manager with `max_tokens=64000` and `output_config={"effort": EFFORT}`, the same effort the main loop uses (`"xhigh"`). The loop then does this:

```python
    response = stream.get_final_message()
messages.append({"role": "assistant", "content": response.content})
if response.stop_reason == "pause_turn":
    continue
```

The append comes before any check, so every response enters the history.

**Request 1, `tool_use`.** Suppose the response calls `bash` and also names `grep_files`, a tool that was never offered. The bash command runs. The stray call gets an error result instead of crashing the loop:

```python
{
    "type": "tool_result",
    "tool_use_id": block.id,
    "content": "unknown tool: grep_files",
    "is_error": True,
}
```

The list now has three messages.

**Request 2, `pause_turn`.** The assistant content is appended and the loop requests again without adding a user message, which makes four.

**Request 3, `max_tokens`.** This stop reason is neither of the two above, so the loop joins the text blocks and returns them. Because the response was cut short, it adds "(warning: subagent response was truncated at max_tokens)". Any other final stop reason would return the text without that warning.